A problem the team has actually run into justifies a new entry in Claude Code's project context file, while a theoretical worry about what Claude might need does not. That rule comes from Anthropic's guide of November 25, 2025, which sees the file as a way to supply architectural context, set up workflows and link Claude with the team's development tools. The file the rule governs is CLAUDE.md.